An indie studio is building a fantasy game in which players chat with a tavern keeper voiced by Claude. The team put the line "talk like an innkeeper" in the first message and hoped for the best. Testers report that the innkeeper sometimes slides into sounding like a generic assistant.

For role-based applications on Claude Platform, a consistent character requires deliberate prompting. Anthropic recommends two techniques.

The first is setting the role in the system prompt, the instructions kept separate from the user's messages. Defining the innkeeper's role and personality there lays a strong foundation for consistent responses.

The second is preparing Claude for possible scenarios by listing common situations together with the expected responses. The studio might cover a player asking for rumors, haggling over a room or mentioning smartphones, and write out how the innkeeper replies to each. Such a list helps Claude handle diverse situations without breaking character.